**Optional but recommended Ubuntu packages for the Zoom Meeting SDK**

The Meeting SDK Linux reference in the partner-built Zoom plugin (anthropics/knowledge-work-plugins) has a group of seven packages that it marks "Optional but recommended" for the Zoom Meeting SDK on Ubuntu 22/23. They are kept separate from the X11/XCB libraries, which the reference says the SDK requires. The command is:

```bash
apt-get install -y --no-install-recommends --no-install-suggests \
    libdbus-1-3 \
    libglib2.0-0 \
    libgbm1 \
    libxfixes3 \
    libgl1 \
    libdrm2 \
    libgssapi-krb5-2
```